Priya runs IT for a shipping company. She publishes a Claude Code policy from claude.ai and also has an older `managed-settings.json` on every Linux laptop. Most keys in the file do nothing, yet a few still take effect.

This is the default behavior of Claude Code managed settings. With `managedSourcesBehavior` at its default, `"first-wins"`, Claude Code selects one managed source by rank and reads most keys only from it. Remote settings rank first, then MDM or OS-level policies, then managed settings files. These three are the admin sources.

A lower-ranked admin source can still set a specific group of cross-source keys, such as the sandbox locks, `forceRemoteSettingsRefresh` and `env`. The HKCU registry on Windows ranks fourth, is user-writable and is not an admin source. Priya can run `/status` to see the source Claude Code used and the ones it skipped.